**Q: What happens to the segment breakdown in S&P Global's IB/M&A tear sheet when there's no segment data for the company?**

Normally the Revenue & Segment Breakdown is a table with columns for segment, revenue ($M), % of total and YoY (year-over-year) growth. When segment data isn't available, the tear-sheet skill in S&P Global's plugin (anthropics/financial-services) tells Claude to replace the table with 2-3 sentences that describe the revenue mix qualitatively. Its example sentence is "Revenue is primarily derived from subscription licenses (~70%) and professional services (~30%)." The skill's reasoning is that a blank table looks broken, while a qualitative description still conveys useful information.